To learn whether raw video data has started or stopped, a Windows application on the Zoom Video SDK inspects a `RawDataStatus` value delivered to its raw data pipe delegate. The Zoom plugin's `RawVideoCapture` example makes the comparison `status == RawData_On`. A match prints "Raw data started", and any other status falls to the `else` branch, which prints "Raw data stopped". The callback that receives the value is declared as follows:

```cpp
void onRawDataStatusChanged(RawDataStatus status) override;
```